**I opted an image into resize errors, and the rejection says its source dimensions couldn't be determined. Shouldn't an unknown size just go through?**

The Claude Messages API takes the opposite position. When an image block sets `"oversized_image": "error"` under `transformations` and the API is unable to establish its dimensions, the request is refused instead of letting the image pass.

You get a different message from the usual one. An oversized image's error quotes its dimensions and the largest size that fits; this one reports only that the source dimensions could not be determined, so code that matches on the resize wording should handle it as a separate case. The guarantee holds in both situations: an image set to `"error"` never reaches the model resized.